**I set the budget amount to "5" expecting five dollars, and the session paused almost at once. What did I get wrong?**

**Answer:** You capped it at five cents. In Claude Managed Agents (beta), `max_list_cost.amount` counts US cents, and it takes a whole number written as a string. Five dollars is `"500"`, and `"125"` is $1.25. Multiply your dollar figure by 100 and leave out any decimal point.

The field's spelling depends on your SDK language:

| Language | Field |
| --- | --- |
| Java, PHP | `maxListCost.amount` |
| C#, Go | `MaxListCost.Amount` |
| Other languages | `max_list_cost.amount` |

Because your session was created with a budget, you can still change its cap to the amount you intended.